A museum archivist has hundreds of pages of cataloguing rules. He worries that if he packages them for Claude, all of that text will sit in front of the model during every conversation.

According to the skill-creator skill (anthropics/claude-plugins-official), a skill, meaning a directory with a SKILL.md file and optional bundled resources, loads in three levels. The approach is called progressive disclosure:

1. Metadata, the name plus description at about 100 words, is always in context.
2. The SKILL.md body, ideally under 500 lines, is in context whenever the skill triggers.
3. Bundled resources load as needed. They are unlimited in size, and scripts can execute without being loaded.

The archivist can therefore keep his cataloguing rules in bundled reference files, which are read only when needed. The skill's guide adds that these counts are approximate and that a skill can go longer if needed.